**What's the blast radius of hard deletes through the EFS review role?**

Three prefixes and one kind of session. For a customer-held Amazon S3 bucket under Claude Platform's Enterprise Frontier Safeguards (EFS), the review role's permanent deletion comes from this statement, where `RetentionBucket` is the stack's bucket:

```yaml
- Sid: ReviewRemovalDeletesVersions
  Effect: Allow
  Action: s3:DeleteObjectVersion
  Resource:
    - Fn::Sub: "${RetentionBucket.Arn}/review-cases/*"
    - Fn::Sub: "${RetentionBucket.Arn}/review-summaries/*"
    - Fn::Sub: "${RetentionBucket.Arn}/review-notices/*"
  Condition:
    StringEquals:
      aws:SourceIdentity: anthropic-efs-review-removal
```

The session's source identity, the label that names its job, must be `anthropic-efs-review-removal`. Such a session has just one other S3 action: `s3:ListBucketVersions` on the same three prefixes. The customer's `review-responses/` prefix and the `transcripts/` prefix fall outside both grants.